**Storage in Google Cloud, configuration on the Claude API**

Enterprise Frontier Safeguards (EFS) on Google Cloud's Agent Platform divides its work between two places. The data sits in Google Cloud: encrypted copies of covered prompts and responses are held in Cloud Storage buckets inside the customer's own project. The settings that name those buckets are made with Anthropic. EFS itself is in beta.

The tool for those settings is the data controls API, also in beta. It assigns a project's Cloud Storage buckets and, optionally, its Cloud KMS keys. Although the resources belong to Google Cloud, calls to this API go to the Claude API rather than to Agent Platform.

Three prerequisites apply before a customer can use it:

1. A Claude Console organization, specifically one that isn't managed through a cloud provider.
2. Proof of ownership for each Google Cloud project involved. A project counts if it sends requests or if it holds a key or a bucket.
3. Approval from Anthropic to set keys and buckets.

Consider a company that sends requests from one project, keeps its bucket in a second and keeps a Cloud KMS key in a third. It must prove that it owns all three. The setup guide from the Anthropic account team explains how to meet each requirement.

Configuration and activation are separate steps. A bucket that has been set through the data controls API remains unused by EFS until the customer opts the project in, following the procedure in the same setup guide.